**I'm setting AWS keys in my shell for Claude Code on Amazon Bedrock. A coworker says I always need a session token too, but I was never given one. Am I missing something?**

Probably not. `AWS_SESSION_TOKEN` is needed only for temporary credentials. If your access key belongs to an IAM user, omit that line. The variables apply to the current shell only.

Bash or Zsh:

```bash
export AWS_ACCESS_KEY_ID=your-access-key-id
export AWS_SECRET_ACCESS_KEY=your-secret-access-key
export AWS_SESSION_TOKEN=your-session-token
```

PowerShell:

```powershell
$env:AWS_ACCESS_KEY_ID = "your-access-key-id"
$env:AWS_SECRET_ACCESS_KEY = "your-secret-access-key"
$env:AWS_SESSION_TOKEN = "your-session-token"
```

AWS does warn against IAM user access keys for purpose-built software development or work with real data.